A scheduled task in Claude Cowork is built from your prompt. At creation, Claude saves that prompt as the task's instructions and then carries them out at the cadence you chose. Each scheduled task runs as its own Cowork session. Once the results are ready, you review them the same way you would review the output of any other task. Scheduled tasks are offered on all paid Claude plans.